# Two Amazon Bedrock endpoints and what belongs to each

Amazon Bedrock serves Claude through two endpoints, and tooling and IAM names differ between them.

The `bedrock-mantle` endpoint hosts Claude in Amazon Bedrock, which exposes the Messages API. Its URL has the form `https://bedrock-mantle.{region}.api.aws/anthropic/v1/messages`, which becomes `https://bedrock-mantle.us-east-1.api.aws/anthropic/v1/messages` in `us-east-1`. A body written for the Claude API has the right shape here, and streamed responses use standard SSE. The `bedrock-runtime` endpoint hosts the `InvokeModel` and `Converse` APIs.

Command-line access is the first difference. The `ant` CLI does not sign requests for `bedrock-mantle`, so calls to it go through cURL or the SDK. The CLI can call `bedrock-runtime`.

Bearer tokens cross the boundary. A bearer token, an Amazon Bedrock API key in AWS's terms, lets software call without signing, and the same token works on both endpoints. Permission to use it is checked under separate names, though, because each endpoint has its own IAM action and condition key. An administrator who wants to block long-term tokens therefore writes one Deny statement per endpoint.

A team that works only with the Messages API can overlook the statement for `bedrock-runtime`. That statement denies `bedrock:CallWithBearerToken`, sets `Resource` to `*`, and uses `StringEquals` to require that `bedrock:bearerTokenType` equals `LONG_TERM`. Both identifiers start with `bedrock:`, while the matching names for the other endpoint start with `bedrock-mantle:`. Without this statement, the policy leaves long-term tokens usable on `bedrock-runtime`.

Even with both statements in place, the policy governs use alone, and long-term tokens can still be generated.